**`$.prompt.media` in a Claude Code mod**

`$.prompt.media` is a call that a Claude Code mod makes with the `id` of an attachment. It has to be made inside a `prompt.submit` hook, and specifically inside the hook whose `e.attachments` lists the `id` being passed. A call that breaks this condition produces the error:

```
no prompt.submit in flight carries an attachment under that id
```

Look up `$.prompt.media` in the types for your build of Claude Code.